The lowest cost in an agent sweep did not come with passing quality in the Claude Cookbook's "Cost Optimization on the Claude API" (August 9, 2026). One configuration handled insurance claims for roughly two cents each, $200 and $189 per 10,000 tasks over two trials, but got only 7/10 and then 4/10 right when the bar was all ten claims. That cheapest and failing setup was cached Haiku, meaning Haiku with prompt caching turned on.